**A trailing slash can break a federated exchange**

Two issuer URLs that look nearly the same, where one ends in a slash or includes a port that the other omits, count as different to Claude Platform's Workload Identity Federation. A different scheme has the same effect, and verification fails on even a single mismatched character. When an exchange is denied, decode the identity provider's JWT and set two values side by side: the token's `iss` claim and the issuer's registered `issuer_url`.